**Finding what two teammates did**

Priya, an IT administrator, downloads her organization's entire activity history and searches it by hand whenever she needs to see what two particular colleagues changed. The Claude Compliance API can narrow the results on the server instead. Its endpoint `GET /v1/compliance/activities` takes an optional `actor_ids[]` query parameter that keeps only activities performed by the listed actors. At present the filter supports only IDs of the `user_...` form.

She first looks up the IDs with `GET /v1/compliance/organizations/{org_uuid}/users`, then passes them in:

```http
GET /v1/compliance/activities?actor_ids[]={user_id_1}&actor_ids[]={user_id_2}
anthropic-version: 2023-06-01
```

If her script already uses `user_ids[]` on other compliance routes, that name works here too. It is an alias for `actor_ids[]`, offered for consistency, and a request carrying both parameters has the two lists merged.